Send the request with automatic summarization enabled, then save everything that comes back: those two moves let a Python application carry a long Claude Opus 5.6 conversation forward on the Messages API.

```python
response = client.beta.messages.create(
    betas=["compact-2026-01-12"],
    model="claude-opus-5-6",
    max_tokens=16000,
    messages=messages,
    context_management={"edits": [{"type": "compact_20260112"}]},
)

# Append the response (including any compaction block) to continue the conversation
messages.append({"role": "assistant", "content": response.content})
```

The last line preserves the `compaction` block, where the API puts its summary of older context. Here `client` is an `anthropic.Anthropic()` instance and `messages` is the conversation list. This is the basic pattern for threshold compaction, a beta feature.